The two professors who created the AI Fluency Framework, Joseph Feller (University College Cork) and Rick Dakan (Ringling College of Art and Design), partnered with Anthropic to write and develop a course for creative professionals. The result of that partnership is the Claude Academy course "AI Fluency for creative work".